**Receiving MCP events at a callback URL**

To have a Model Context Protocol (MCP) server send events to an endpoint as signed POST requests, a client registers an `https` callback URL and keeps refreshing the TTL (time to live) under which the server delivers. This is the webhook mode of the Events extension, one of three optional modes advertised per event type, and the registration call is `events/subscribe`. It comes from SEP-3415, created 2026-10-05, and applies from protocol revision `2026-07-28`.